Some of Kwame's teammates leave settings blank in the configuration file of the Claude Code plugin he maintains for a game studio, and his script must cope. The parsing reference in the plugin-settings skill of Anthropic's plugin-dev toolkit gives two bash patterns for fields missing from the YAML frontmatter of `.claude/plugin-name.local.md`. Both apply after the field has been read into a variable with `grep` and `sed`.

When the script always needs a value, the field-with-default pattern substitutes one if the variable is empty:

```bash
if [[ -z "$VALUE" ]]; then
  VALUE="default_value"
fi
```

When the setting may be absent altogether, the optional-field pattern uses it only if it is non-empty and is not the text `null`:

```bash
if [[ -n "$OPTIONAL" ]] && [[ "$OPTIONAL" != "null" ]]; then
  echo "Optional field: $OPTIONAL"
fi
```

Kwame picks the first for required behavior and the second for extras.